Study how to separate eligible traffic before your admin accepts anything in Anthropic's Verification Portal. The reason is reach. A whole linked project can receive zero data retention (ZDR) upon acceptance on Claude Models on Google Cloud (Google managed). Acceptance can also switch on ZDR access to the Claude models your terms cover in all workspaces that don't have 30-day retention, across the organizations that serve your customers. That second effect occurs when you have Legacy ZDR.